The pitch-deck skill in the Pitch Agent plugin of Anthropic's financial-services GitHub repository lists two chart problems among its common failures when Claude fills a PowerPoint template. The first is a tiny pasted chart, which is fixed by resizing it to fill the designated area and pasting only the chart. The second is source data being pasted onto the slide along with the chart, which is avoided by selecting only the chart object before copying it.